**Q: My understanding is that if a Redshift Data API call times out and I resend it with the same client token, the SQL won't execute a second time. Correct?**

Correct, provided the retry comes within 8 hours. In the `ExecuteStatement` action of the Amazon Redshift Data API, `ClientToken` is an idempotency key, meaning a value that marks repeated requests as the same request. It can be 1–64 characters long. The redshift-api skill in Anthropic's claude-tag-plugins repository states that a retry with the same token within 8 hours returns the original statement `Id` instead of running the statement twice. Include the field on the first request and reuse the identical value when you retry:

```json
"ClientToken": "c2f0...-idempotency-uuid"
```